**The log shows no session ID**

A comic-book pricing guide runs many appraisal sessions on self-hosted Claude Managed Agents on Kubernetes. One is suspect, two pods show `Terminating`, and the developer has to know which to hit, because the kill command ends another session's work if it runs in that session's pod.

For each pod, she prints its session ID from the `fetch` container's logs:

```bash
kubectl -n cma logs cma-sandbox-x7k2p -c fetch | grep "assigned session"
```

The first pod shows someone else's ID, so she leaves it alone. The second prints nothing, so she retries with `--previous` added after `fetch`. It still shows no ID, and such a pod is treated as belonging to her session. After deciding whether to copy the session's files, since `/workspace` can go with the pod, she ends its processes:

```bash
kubectl -n cma exec cma-sandbox-x7k2p -c worker -- \
  /bin/sh -c 'kill -KILL -1'
```